When a generated accessor in the Anthropic SDK for Java returns a field, pulling that field by name from a `JsonValue` is an Important review finding, whether the code goes through `_json()`, `asObject()` or `JsonValue.from(model)`. A diff that adds code and also adds an entry for that code to `config/detekt/baseline-*.xml` is reported at the same level. Both rules sit under "This repository's own rules" in REVIEW.md of anthropics/anthropic-sdk-java.